A nightly script that sorts agent events by workspace crashed at a travel startup, and the stack trace points to the line that reads the workspace value. The script assumed that the value is always there. In the Claude API's compliance activity feed, `GET /v1/compliance/activities`, platform agent deployment and agent session activities include `workspace_id` as an optional field that can be null. It may be a string, it may be null, or it may be absent. The fix, in plain Python on one parsed activity, covers all three cases:

```python
workspace = activity.get("workspace_id") or "no workspace"
```

The required identifiers are safer keys for grouping: `deployment_id` on types such as `platform_agent_deployment_created`, and `session_id` on types such as `platform_agent_session_created`.